**Q: I expected `claude plugin eval init` to drop some empty files, but it opened a chat with Claude. What's going on?**

That is the normal behavior in a terminal. The command (Claude Code v2.1.269 or later) opens an interactive Claude Code session for an authoring interview that builds your plugin's eval suite with you. Claude works through these steps:

1. It reads the plugin.
2. It asks you what the plugin should do well.
3. It proposes cases and graders.
4. It writes the case files.
5. It runs the cases and reviews the grades with you, checking that the graders score the way you would.

For a blank template instead of the interview, pass `--bare` along with a case name.